On Node.js, `streamIdleTimeout` changes only the Anthropic TypeScript SDK's own limit on how long a started stream may go without data. Node's `fetch` has a 5-minute limit of its own, which stays in force. To raise that one, pass an `Agent` from `undici` version 7 through `fetchOptions`:

```typescript
import { Agent } from "undici"; // version 7

const client = new Anthropic({
  streamIdleTimeout: 15 * 60 * 1000,
  fetchOptions: { dispatcher: new Agent({ bodyTimeout: 15 * 60 * 1000 }) }
});
```

With this client, both limits are 15 minutes.